**Our gateway rejects the review part of requests. What happens to Manual mode users in the Claude tab: do they get stuck?**

Usually not. In Claude Desktop 19.28495.1 or later, a Claude tab session in **Manual** mode asks the model provider behind the LLM gateway for a safety review. When the gateway or the provider refuses that request, the session normally retries it with the review left out, and shell commands then run unreviewed. Work continues, but without the check. The exception is certain errors, `401` being one example, after which there is no successful fallback and the turn fails. If users report failing Manual mode turns, look at which error your gateway or provider returns.